**Worked example: matching requests to `cocounsel-legal:deep-research`**

Suppose a user has added CoCounsel Legal, a plugin from the Claude marketplace on claude.com, to Claude. The plugin includes a skill called `cocounsel-legal:deep-research`, and the skill's description sets out the requests for which Claude should use it. The description begins: "Use this skill whenever a user specifically requests legal research or Westlaw Deep Research, asks for CoCounsel Legal or cocounsel legal support". The three sample requests below each meet one of those conditions.

1. "Please do legal research on this question." The user has specifically requested legal research, which is the first condition that the description names.
2. "Run Westlaw Deep Research on this issue." Here the user asks for Westlaw Deep Research by name, so the request meets the second condition.
3. "I need CoCounsel Legal support with this." Asking for support from CoCounsel Legal is a condition of its own, and the description lists the lowercase form "cocounsel legal" as well.

In all three cases, the description directs Claude to the same skill.

The plugin's marketplace listing also says what CoCounsel Legal produces. By its account, the plugin delivers comprehensive Westlaw Deep Research reports, and those reports cite Westlaw and Practical Law sources. The citations are described as inline and linked, so they appear within the body of the report as links.